**The Mythos models and their Fable counterparts**

Anthropic's Mythos models are restricted to verified organizations. The line began with the invitation-only `claude-mythos-preview`, followed by Claude Mythos 5, Claude Mythos 5.1 and Claude Mythos 5.2.

Claude Mythos 5 (`claude-mythos-5`) is an earlier release alongside Claude Fable 5, and it can still be selected by ID. It ran no safety classifiers, and as a result `stop_reason: "refusal"` never appears on it.

Claude Mythos 5.1 (`claude-mythos-5-1`) is the same model as Claude Fable 5.1 in capabilities, limits, per-token pricing and API behavior, with one difference. The history-editing check, which concerns conversations whose earlier turns have been altered, is enforced by default for Claude Mythos 5.1 on the Claude API, Vertex and Foundry. This version runs safeguards that depend on the access program, so callers must handle a `refusal` stop reason. Claude Platform on AWS does not offer it.

Claude Mythos 5.2 (`claude-mythos-5-2`) is the same model as Claude Fable 5.2, down to the history-editing check enforced for every account. Access comes through Anthropic's verification programs, of which the Cyber Verification Program is one example. The model is available on the Claude API and on Claude Models on Google Cloud (Anthropic managed). Its docs do not list it for Claude Platform on AWS, and other platforms should be confirmed on its docs page.

All three numbered versions draw on one combined rate limit, so traffic to Claude Mythos 5.2, Claude Mythos 5.1 and Claude Mythos 5 counts together. For new work, an organization with access should pick `claude-mythos-5-2`, and one without it should pick `claude-fable-5-2`.